**Q: Code review question. A teammate wrote an exhaustive `switch` on the Claude Tag API's `error.details.error_code` that throws in the default branch. Approve it?**

Ask for a change to the default branch. The Claude Tag API (in beta, for Claude Enterprise organizations only) might add values to `error.details.error_code` at any time, so the switch can be complete today and incomplete tomorrow. Keep an unrecognized code as a plain string and let the response's HTTP status decide what happens next. For example, an unfamiliar code on a `429` still means waiting for the `retry-after` seconds and resending.

Check the rest of the client for the same pattern. Several `type` fields, including those of a guest policy and a reply mode, can also gain values, and an unknown one should be accepted as a string without raising an error.